# The Sonnet family in early 2026: why three migrations ended at Claude Sonnet 4.6

Developers on Claude Sonnet 3.7, Claude Sonnet 4 and Claude Sonnet 4.5 had different reasons to move between February and June 2026, and Anthropic pointed each group toward Claude Sonnet 4.6.

For Claude Sonnet 3.7 (`claude-3-7-sonnet-20250219`), the reason was retirement. The model was withdrawn on February 19, 2026, and all requests to it returned an error from then on. Researchers had one avenue left: they could request ongoing access through the External Researcher Access Program.

Claude Sonnet 4 (`claude-sonnet-4-20250514`) received advance notice. Its deprecation was announced on April 14, 2026, with retirement on the Claude API scheduled for June 15, 2026.

Long prompts supplied the third reason. On March 13, 2026, the 1M token context window left beta for Claude Sonnet 4.6 and Claude Opus 4.6. Requests over 200k tokens worked on those two models automatically, at standard pricing and with no beta header. Claude Sonnet 4.5 and Claude Sonnet 4 kept the 1M window in beta only, and on March 30, 2026 Anthropic set April 30, 2026 as that beta's end. After that date, `context-1m-2025-08-07` would have no effect on either model, and a request beyond the standard 200k-token window would return an error. Claude Opus 4.6 was the other recommended destination for these workloads.

Two further changes on March 13, 2026 concerned 1M-context work in general. The dedicated 1M rate limits were removed for all supported models, so standard account limits applied across every context length. The media limit also rose from 100 to 600 images or PDF pages per request when the 1M window was in use.